**Q: I've coded for years, and I noticed that the anthropics/healthcare procedure-coding skill seems to keep J-codes off the claim list on purpose. Am I reading that correctly?**

You are, and Q-codes are excluded too. In its output step, the procedure-coding skill in Anthropic's anthropics/healthcare repository gives Claude this instruction: "Do not output J#### or Q#### codes." Codes made of J or Q followed by four digits stay out of the final list of claim codes. Other letter-prefixed HCPCS Level II families are still in scope when the documentation supports them, including C-codes for devices and certain facility-administered drugs, A-codes for dispensed supplies, and U-codes for high-throughput infectious-disease lab tests.